The Gusto branch of the payroll cross-check in month-end-prep, a skill in Anthropic's Small Business plugin, uses two calls. First comes `list_payrolls` with `include=totals`; Claude keeps the payrolls whose `check_date` falls in the target month and reads `gross_pay`, `employer_taxes`, `employee_taxes` and `net_pay` from each `totals`. Second comes `list_contractor_payments` over the same date range with `group_by_date=true`, from which Claude takes `total.wages` and `total.reimbursements`. The contractor totals cover US contractors only, and the close packet's footnote must state that limit.